Google Cloud customers can use Claude in an Anthropic-managed or a Google-managed form, and both versions of Claude Models on Google Cloud can hold tool arguments to a JSON Schema. The same holds for Microsoft Foundry, Claude Platform on AWS, Amazon Bedrock, Amazon Bedrock (bedrock-runtime) and the Claude API itself. On all seven, the Messages API delivers this capability under the name strict tool use, enabled with `strict: true` on a tool definition.